# Code review: summarizing Compliance API activities in Python

This function turns one parsed item from the `data` array of `GET /v1/compliance/activities`, the Claude Platform Compliance API's activity feed, into a log line.

```python
def describe(a: dict) -> str:
    t = a.get("type")
    if t == "platform_telemetry_destination_workspace_added":
        return f"added {a['workspace_id']}"
    if t == "platform_vault_credential_created":
        return f"{a['credential_id']} in {a['workspace_id']}"
    if t == "platform_user_profile_deleted":
        return f"deleted profile {a['id']}"
    if t == "platform_telemetry_destination_updated":
        return a["updates"][0]["current_value"]
    return str(t)
```

**Workspace branch.** A telemetry destination is a registered endpoint that receives telemetry, and this activity concerns its workspace list. Print `telemetry_destination_id` too, and handle `platform_telemetry_destination_workspace_removed` here. Both types carry that string and `workspace_id`, the tagged ID ("wrkspc_01HX...") of the workspace put on or taken off the list.

**Credential branch.** Here `workspace_id` is optional, so indexing it can raise `KeyError`. The vault, the container that stores the credential, is named by `vault_id` ("vlt_01HX..."), next to `credential_id` ("vcrd_01HX..."). The `platform_vault_credential_archived` activity has these same fields.

**Profile branch.** The deleted user profile's tagged ID is in `user_profile_id`, so read that field instead of `id`.

**Update branch.** `updates` is optional and can be empty. Each entry has a `type` naming the changed field (`endpoint_url`, `traces_content_mode`, `traces_endpoint_url`, `workspaces` or `unspecified`) with `previous_value` and `current_value` strings. Report them all:

```python
return "; ".join(
    f"{u['type']}: {u['previous_value']} -> {u['current_value']}"
    for u in a.get("updates") or []
)
```